**Q: What counts as a pass when I grep the tunnel client log on a Docker Compose Claude Enterprise MCP tunnel?**

Two things have to be true of the output from this command, run in the deployment directory:

```bash
docker compose logs tunnel-client | grep -E "relay authenticated|at capacity"
```

First, the `relay authenticated` lines must name your routes. That message means Anthropic accepted the connect token. Second, the output must contain no `at capacity` line. If either condition fails, the connection check hasn't passed. The Helm version of this check adds a third condition, that each gateway pod shows `2/2` under `READY`, but on Docker Compose the two log conditions are the whole check.